**The claim tree in html-plan**

The html-plan plugin, in the anthropics/claude-plugins-community repository, turns a request into one HTML page whose plan is a tree of claims. Two elements build the tree: `doc-plan` for the plan and `doc-claim` for each claim in it.

A claim has a fixed internal order. It begins with a `<p>` that states the claim, and `<code>` and `<b>` are allowed inside that paragraph. One exhibit follows, such as a mockup or a snippet. After the exhibit comes a `doc-ask` or a `doc-note` when one is needed, and the child claims come last. In return the reader gets numbered claims, a comment button on each one, a count of decisions on every closed parent, and parents that stay pinned during scrolling. A tap on a claim opens it and every claim under it.

The `open` attribute on `doc-plan` sets how far the tree starts open. It accepts `0` to `3`, or `needs`, which opens only the paths that lead to decisions. The default is `0`: all claims are closed, so the page begins as the list of level-1 claims. The plugin's blocks reference says to leave it at the default.

Three attributes belong to `doc-claim`:

- `aux="shared"` and `aux="scope"` mark the two last branches, which carry no number.
- `id` makes a claim a link target for `<a href="#id">`. A link into a closed claim opens the way to it.
- `at="path:line"`, on a level-3 claim, ties the claim to the call row that has the same `@ path:line`, so that a tap on the row opens the claim. When such a claim has no `<p>`, the file name becomes the claim.